**Operator service account: effect of a change and of an archive**

An app's operator service account, the sole account able to bill linked customers in Claude Platform's Linked billing beta, is risky to alter after customers have linked. The two edits have different reach:

| Action | Effect |
| --- | --- |
| Change the operator service account | Customers' OAuth tokens stop billing |
| Archive the operator service account | All billing as your app stops |

Either action can therefore halt some or all of the billing done as your app.